**The hand-written directories of anthropic-sdk-python**

`src/anthropic/lib/`, `examples/` and `tests/lib/` are the three hand-written directories in anthropic-sdk-python, the repository of the official Python SDK for the Claude API. The code generator never touches them. They are the exception in a codebase that is mostly generated from the OpenAPI spec. On top of that generated base sit the hand-written helpers, tool runners, credentials and middleware.